# Worked example: reading the activity for a newly added MCP server

An administrator adds an MCP server and supplies enterprise managed authorization (auto-connect) settings in the same step. The Claude Compliance API feed (GET `/v1/compliance/activities`) records those settings as `mcp_server_managed_auth_updated`, the type used whenever they are set, changed or cleared, including during an add or an edit. Here is a shortened activity with illustrative values:

```json
{
  "type": "mcp_server_managed_auth_updated",
  "mcp_server_id": "mcpsrv_01Ab...",
  "mcp_server_name": "Ticket tracker",
  "mcp_server_url": "https://mcp.example.com",
  "managed_auth_mode": "claude",
  "allowed_scopes": "tickets.read tickets.write",
  "partner_tenant_id": "tenant-42",
  "previous_allowed_scopes": null,
  "previous_authorization_server_issuer": null,
  "previous_built_in_roles_included": null,
  "previous_individual_auth_enabled": null,
  "previous_managed_auth_enabled": null,
  "previous_partner_tenant_id": null
}
```

**Server.** `mcp_server_id` and `mcp_server_name` identify it. `mcp_server_url` shows no path because it never includes one: it keeps scheme, host and port, and omits the default port. It would be null if unavailable or on an activity recorded before the field was limited to the origin.

**Before and after.** All six "previous_" fields are null because a new server had no earlier settings. The unprefixed fields describe the result of the change. Had the administrator cleared the settings instead, those fields would be the null ones.

**Scopes.** Splitting `allowed_scopes` on spaces yields the two OAuth scopes that managed authorization may request. An empty string would permit none, while null would mean no restriction or no settings.

**Tenant.** `partner_tenant_id` comes from the Tenant ID field of the managed authorization setup and is the organization's ID at the connected service. Under Claude-issued auth ("claude"), identity assertions include it so that the service routes them to that tenant. It is null when unset and in all other modes.